The Claude Ultra plan gives subscribers three options after they reach their usage limits in Claude Code. They can enable usage credits to keep using Claude on Ultra past the general weekly limit or the separate weekly limit for Fable. They can switch to a Claude Console account and purchase API usage credits for intensive coding sprints. Or they can wait until the limits reset. The monthly API credits included with Ultra are not usable in Claude Code or the Claude apps, including for usage credits.